Rafael is a consultant who deploys the Claude Office add-in for several client companies. Preparing his third rollout with `entra_sso=1` in the manifest, he starts hunting for the new client's tenant ID, assuming the approval link must be customized for each company.

He can stop looking. The Entra SSO admin consent URL from the claude-for-msft-365-install plugin's consent command is identical for every customer and needs no substitution:

```
https://login.microsoftonline.com/organizations/adminconsent?client_id=c2995f31-11e7-4882-b7a7-ef9def0a0266&redirect_uri=https://pivot.claude.ai/auth/callback
```

The reason lies in the `/organizations/` part of the path, which resolves the tenant from whoever signs in. When the client's Global Admin opens the link, the approval applies to that admin's tenant. Rafael sends the same URL, unchanged, to each client, and each client's Global Admin accepts it once for their own tenant.